Zoom Contact Center has agent routing profiles and consumer routing profiles, and each kind has one API to get a single profile and another to list them. All four of these read APIs share one classic Zoom OAuth scope for viewing routing profile information. In `classic-scopes.md`, which the Zoom plugin for Claude includes in anthropics/knowledge-work-plugins, that scope appears as `contact_center_routing_profile:read:admin`.